**Q: Our cloud admins gave me a list of Google Cloud projects and Azure subscriptions for the EFS form. Is anything else worth asking them before I start linking?**

Find out how each account is used. When you link a cloud account in an Enterprise Frontier Safeguards (EFS) application, Anthropic's Verification Portal can ask whether that account is for internal use or customer use. It's not a field to guess at, because changing the answer afterward can take a support request.

Check the setup guide's definitions of the two terms and note an answer beside every account ahead of time; a vendor's link lasts only about an hour. EFS, which is in beta, is for internal use only unless Anthropic approves your company to offer it to your customers.